# Code review: an operator-paid request under Linked billing

A pull request adds a call that our organization should pay for, even though the customer is connected through Linked billing (beta, Claude Platform OAuth apps, Claude API). The Python SDK code under review:

```python
message = client.beta.messages.create(
    model="claude-opus-5-6",
    max_tokens=1024,
    messages=[{"role": "user", "content": "Hello, Claude"}],
    billing_policy={"type": "billing_policy", "bill_to": "self"},
)
```

**Comment 1: the profile is missing.** Paying ourselves doesn't mean dropping the customer's identity. Pass `user_profile_id`, which the SDK sends as the `anthropic-user-profile-id` header, so that the request counts in that profile's usage.

**Comment 2: the beta header is missing.** An explicit `"bill_to": "self"` requires it. With both fixes:

```python
message = client.beta.messages.create(
    model="claude-opus-5-6",
    max_tokens=1024,
    messages=[{"role": "user", "content": "Hello, Claude"}],
    betas=["user-profiles-billing-2026-10-01"],
    user_profile_id="uprof_01HV9Z",
    billing_policy={"type": "billing_policy", "bill_to": "self"},
)
```

**Comment 3: a shorter form exists.** Leaving out `billing_policy` also makes us the payer, and then the beta header is optional:

```python
message = client.messages.create(
    model="claude-opus-5-6",
    max_tokens=1024,
    messages=[{"role": "user", "content": "Hello, Claude"}],
    user_profile_id="uprof_01HV9Z",
)
```

**Comment 4: consider the refusal.** Should Anthropic limit our organization to billing customers, both corrected versions are refused with `linked_billing_required`. On `/v1/messages` the code is found in `error.details.error_code`.

**Comment 5: the test plan.** The description proposes checking `message` to tell our paid calls from customer-billed ones. That won't work, since a successful billed request returns a normal response that names no payer. Billing has to be checked in the Claude Console.